An organization may vanish from a newer version of a Claude Mobile app, and its saved copy, unsent drafts included, may later be removed from the phone. The user's account loses nothing when this happens. On an older app version the user is still blocked, possibly with only a generic error, and saved data stays in place, as it does on an offline phone. These are effects of the Mobile app restriction setting on Team and Enterprise plans.